# Questions about thinking on Claude Sonnet 5.5

**How is thinking switched off on Claude Sonnet 5.5?**
Send the value below. The older `thinking: {type: "disabled"}` returns a 400 on this model, with a message that begins `To turn thinking off on this model, send "thinking": {"type": "between_tools"}`.

```json
"thinking": {"type": "between_tools"},
"output_config": {"effort": "high"}
```

**What limits apply to `between_tools`?**
Effort has to be `high` or lower, no other `thinking` field can accompany it, and per-message effort changes are ruled out. Running with thinking on at a lower effort is the other option.

**Can shared code send `between_tools` to every Claude model?**
No. Only Claude Sonnet 5.5 accepts it, and even there effort `xhigh` or `max` yields a 400. For the other cases, leave `thinking` out.

**An edited history gave `Invalid signature in thinking block`. Does `prefix_mismatch_behavior: "drop_block"` fix it?**
That setting works only while thinking is on, so it cannot be combined with `between_tools`. The recovery that remains is to strip the named thinking block plus all later ones, leaving text and tool calls untouched. When the history includes `role: "system"` messages or two consecutive messages with the same role, strip every thinking block.

**Why does the API say `block_binding: Extra inputs are not permitted`?**
The field `thinking.block_binding` is a beta feature that needs the `thinking-binding-controls-2026-08-01` header, and the 400 appears when the header is missing. Supply it where the controls beta is offered. On other platforms, delete `block_binding`, strip the thinking blocks and send the request again.